The value `true` is what the `disable-model-invocation` field carries in the command that onboards a Code-with-Claude Makers Cardputer. The line sits directly under the `description` field, in the frontmatter (the block of fields at the top of the file):

```
disable-model-invocation: true
```

The command with this setting is `/maker-setup`, which the cwc-makers plugin's README calls the intended entry point. It is defined in `commands/maker-setup.md` of that plugin, in the anthropics/claude-plugins-official repository.